`environments.NewEnvironmentWorker` creates the full worker for self-hosted managed-agents sessions in the Anthropic Go SDK. It lives in `github.com/anthropics/anthropic-sdk-go/v2/lib/environments`. Calling `worker.Run(ctx)` polls the environment for work; for each session it sets up the workdir and skills, runs your tools, and keeps the work item alive until the session is done. `worker.HandleItem` performs those steps for a single item you have already claimed.

```go
worker := environments.NewEnvironmentWorker(client, environments.EnvironmentWorkerOptions{
	// ...
})
worker.Run(ctx)
```